# Troubleshooting: Claude Code won't resume the session you asked for

## Symptom: `No conversation found with session ID: <session-id>`

Claude Code prints this when `claude --resume <session-id>` matches no stored session.

Your location is not a restriction, because the command runs from any directory and can reach sessions that started elsewhere or moved with `/cd`. Claude Code checks the current project directory and its git worktrees first, and every other project on the machine second.

Check for a duplicate. The search through other projects accepts an ID only when exactly one of them holds a transcript with messages for it. If you copied a transcript file by hand into a second project, the ID is reported as not found, which prevents an arbitrary copy from being resumed.

## Symptom: a label like `my-app-3f` doesn't resume anything

That label is the default display name, built from the working directory's name and a two-character suffix when an unnamed interactive session starts. You may have seen it in `claude agents --json` output or another listing of running sessions, where it stays until a name you set or a generated title takes over. On versions before v2.1.341 it stays until you name the session or accept a plan. It is not a resume handle, so pass the generated title or the session ID instead.

## Symptom: the session has no generated title

The generated title is a brief summary of your first prompt, produced in the background by the small/fast model (normally Haiku-class). Two conditions leave a session without it:

* The session was a `claude -p` run launched directly from a shell or script. Resume it by session ID.
* `CLAUDE_CODE_DISABLE_TERMINAL_TITLE` is set to `1`, which withholds the title from terminal and Agent SDK sessions.